**Which header goes on a request for secret-free MCP access?**

A developer who wants an agent to call an MCP server with no token or secret to create, store or rotate adds `-H "anthropic-beta: managed-agents-2026-04-01"` to a cURL request. That value is the required beta header. The feature it serves here is the workload authorization grant, a beta capability of Claude Managed Agents on the Claude API. Every model is covered in beta, and the organization has to request access first.